To keep his one-liners short, a hobbyist programmer stores the current folder in a variable and then reuses it. In a Claude Code session, a cleanup written in that style gets singled out:

```bash
D=$(pwd); rm -rf "$D"
```

Claude Code classifies this as a critical-path removal, an `rm` or `rmdir` whose target is, or could be, a directory it protects. The pattern it recognizes is a variable that the same command assigns from a directory-printing substitution, such as `$(pwd)` or `$(git rev-parse --show-toplevel)`. The value of such a variable can name the working directory or the repository root.

His allow rules can't approve the command, and the outcome depends on the session's permission mode. The way to rewrite this kind of target so it passes the check is to use a literal path.